Four hex color codes, `#1a2332`, `#2d8b8b`, `#a8dadc` and `#f1faee`, together make up a single theme's palette in Anthropic's theme-factory skill. In that order they are named Deep Navy, Teal, Seafoam and Cream. The theme that groups them is Ocean Depths, a maritime design whose file in the anthropics/skills repository on GitHub lists exactly these four colors, each with a role covering backgrounds, accents or text.